To see which tools an agent called, what it decided and how it failed, a developer can turn to the Claude Console. Anthropic built session tracing, integration analytics and troubleshooting guidance directly into it, so that each tool call, decision and failure mode can be examined. These Console features serve agents deployed with Claude Managed Agents, the product Anthropic launched in public beta on April 8, 2026.